If a similarity search hands back nothing but a list of numbers, the result is of no use, since what is needed is the text those numbers were generated from. For that reason each embedding should be saved together with its original chunk, or at minimum with a reference to that chunk. Claude Academy's "Building with the Claude API" course applies this rule when it fills the vector database in its RAG (retrieval-augmented generation) implementation.